Nkechi writes automation for a community radio station. She knows roughly which folder holds a stored show-planning note but does not have its ID at hand, and she wants to see what options exist for locating it.

The `anthropic_beta_memory` data source in the Anthropic Terraform provider (public beta) has an optional nested attribute, `find_one_by`, with three optional fields: `depth`, `path_prefix` and `view`. Its `view` field takes "basic" or "full". The default is `basic`, which sets `content` (the memory's text) to `null`. With `full`, each memory includes its content and a page holds at most 20 items. Because Nkechi wants the text, she sets `full`.

```hcl
data "anthropic_beta_memory" "show_plan" {
  memory_store_id = "memstore_..."
  find_one_by = {
    path_prefix = "/notes/"
    view        = "full"
  }
}
```